**What does `work.worker()` actually take care of for me? I'm trying to figure out how much plumbing I still need to write.**

In the Anthropic TypeScript SDK, `client.beta.environments.work.worker({ ... })` is the full worker for serving managed-agents sessions from a self-hosted environment. It is an `EnvironmentWorker`, which is also exported from `@anthropic-ai/sdk/helpers/beta/environments`.

The worker polls the environment for work. For each session, it sets up the workdir (the working directory) and the session's skills, runs your tools, and keeps the work item alive until the session is done. The example configuration passes `environmentId`, `environmentKey`, `workdir` and a `tools` factory. If you have already claimed an item, `worker.handleItem(...)` does the same per-session work for that one item.